**What is `redacted_thinking`? One just appeared in a Claude response with no readable text. Same thing as omitted thinking?**

They're different. The Claude API can return a `redacted_thinking` block when part of Claude's reasoning is redacted for safety. It carries encrypted data and has no text. With `display: "omitted"`, by contrast, you get an ordinary `thinking` block whose text is empty.

Return the redacted block just as you would any thinking block. The common trap is a filter like this Python line:

```python
kept = [b for b in content if b["type"] == "thinking"]
```

It discards `redacted_thinking` blocks with no warning, and the turn breaks. Send the response's `content` back unchanged and the redacted blocks come along.